Starting Claude Code and closing it again with no tool use and no git activity does not, by itself, get an engineer counted for the day. A session outside the Claude Enterprise organization does not count either, while a qualifying session can be local or remote. The same engineer would still be counted after one chat message in Claude, or after one Cowork session that had tool use or message activity. These rules make up the active user metric of the Claude Enterprise Analytics API.